**What a `basket_id` looks like on the wire in MCP**

Someone inspecting Model Context Protocol (MCP) traffic from a shopping-cart server would find that the cart's identifier, `basket_id`, travels as a plain string like any other value. It has no dedicated type, even though it refers to state that persists between tool calls. Values of this kind are called explicit state handles. Their lack of special treatment is intentional: SEP-2567, created on 2026-03-11, replaced session-scoped state with handles and chose not to define them at the protocol level.